Riders ask a bike-share assistant about one docking station at a time, while city planners ask it to compare hundreds of them with a script. The developer was about to maintain two copies of the station lookup tool, one for chat and one for scripts.

A single definition can serve both in the Claude API. Programmatic tool calling lets code in the code execution sandbox call your tools, and `allowed_callers` turns it on for a given tool:

```json
"allowed_callers": ["direct", "code_execution_20260120"]
```

The value `"code_execution_20260120"` admits code running in a `code_execution_20260120` or later sandbox. Keeping `"direct"` beside it means the model can still call the tool in a `tool_use` block.

Check the definition for `strict: true` first. A user-defined tool with that setting can't list a code execution caller, so the station lookup gets one or the other.